Taking a customer's request for quote all the way to a priced quote needs intake, cost data, a design step and quote drafting, in that order. Anthropic's Claude for Manufacturing plugin (in anthropics/claude-plugins-official on GitHub) assigns intake to `customer-inquiry-intake`, the data work to `data-consolidate` and the drafting to `quote-build`. The remaining piece, the design step, is carried out by the skill that links those three together. That linking skill is Chain 1 of the plugin, and its name is `rfq-to-quote`.